Priyanka runs internal tools for a logistics company and has a week to get a bot answering questions inside her company's Zoom chat. She has never built one and wants working code to learn from instead of an empty folder.

The `build-zoom-team-chat-app` skill, part of the partner-built Zoom plugin in Anthropic's `knowledge-work-plugins` GitHub repository, names a first stop for her. Its table of sample applications marks the Chatbot Quickstart as the recommended start. That sample is Zoom's official tutorial, and it lives at github.com/zoom/chatbot-nodejs-quickstart.

A Zoom Team Chat chatbot sends messages under its own bot identity through the Chatbot API, which differs from the Team Chat API that posts as a real user. Since Priyanka wants a bot, she opens the Chatbot Quickstart repository first and works through the tutorial before looking at the other samples.